Fiona Fung, Director of Engineering for Claude Code and Claude Cowork, recommended at Code w/ Claude SF 2026 that engineering leaders track whether Claude-assisted commits are going up, and she attached a warning to that number. In her talk on running an AI-native engineering org, she told leaders not to confuse throughput with success. Throughput, in her account, is one metric, while the real metric is measuring the thing the team is trying to solve. She added that with the right alignment, throughput can help a team solve problems faster.